**My coding assistant keeps suggesting a method that isn't there**

*It tells me to finish a Claude Message Batches job in C# with `await client.Messages.Batches.Results(...)`. Is my Anthropic package too old, or is the suggestion wrong?*

The suggestion is wrong. `client.Messages.Batches` in the Anthropic C# SDK has no method named `Results`. The one that reads a batch's output is `ResultsStreaming`. Give it the batch's ID and consume it with `await foreach`, which hands you one item at a time:

```csharp
await foreach (var item in client.Messages.Batches.ResultsStreaming(batch.ID))
{
    Console.WriteLine(item.CustomID);
}
```

Here `client` is an `AnthropicClient`, and `batch` is the object you got from `Create` or `Retrieve`. Run the loop once `batch.ProcessingStatus` has reached `"ended"`.